The launch checklist for an amateur sports-league scheduler has one open question. Its venue-booking tools come from an outside company's MCP server, reached through Claude's MCP connector, and that company adds and retires tools on its own timetable. Will the assistant's earlier reasoning survive?

Preserved thinking means that replayed `thinking` blocks are checked against the conversation before them. On any model with preserved thinking there are two ways to close the question: test the integration, or pin the MCP server's tool list where that is supported. The MCP connector documentation covers the second under "Pin an MCP server's tool list".

The advice applies to every such model, although the effect differs: a tool list that changes between requests is an edit for Claude Fable 5.2 thinking blocks, and not for Claude Fable 5.1 or Claude Opus 5.5 blocks.